**A picker filled from the provider's model list in Claude Desktop on 3P**

Claude Desktop on third-party (3P) can populate its model picker at launch with the models that the provider lists, a behavior called model discovery that both the provider and the credential kind must support. With no default model set, new sessions start on the first discovered model for any provider other than the Claude API, Claude Platform on AWS, and Claude Models on Google Cloud (Anthropic managed). An administrator gets this behavior by not setting the `inferenceModels` key.